**Acceptance questionnaire for a contractor-built AI security server**

A Claude Enterprise organization that has another team build its Inference hooks endpoint, the HTTPS service returning allow or deny verdicts to Anthropic, can put these questions to the builders.

1. **Which addresses does the firewall admit?** Accept `160.79.104.0/21` and `153.61.216.0/21`, taken from Anthropic's published outbound ranges. An allowlist copied from the inbound ranges is wrong, as those don't cover all of the source addresses.

2. **Is signature verification still performed behind the allowlist?** The answer must be yes. IP filtering narrows exposure, but the same blocks carry Anthropic egress traffic beyond Inference hooks.

3. **Where are the load test results?** Enforcement lengthens every governed request by the server's round trip. Expect evidence of quick verdicts under load before a large organization depends on it.

4. **What does the parser do with a field it has never seen?** It should read what it knows and pass over the rest, without rejecting the request. Ask for demonstrations with an extra frame field, an extra `metadata` key, a new `source.application` value, a content block of unknown `type`, and a message with a `role` besides `user` or `assistant` (a later protocol revision may add one).

5. **Does that tolerance extend to tool arguments?** It must not. Arguments in `input` aren't protocol fields and have to be scanned.

6. **Does any code assume that the actor is a user?** Only `"user"` appears in `actor.type` today, but the union can gain kinds that the server must ignore. For such an actor, and for a label of unrecognized `type`, `type` is the one field certain to exist.